**The `gke.dns` setting of the `cma-sandboxes` chart**

`gke.dns` goes in the settings file of `cma-sandboxes`, the Helm chart for self-hosted Claude Managed Agents sandboxes, and reflects the DNS setup of a GKE cluster. A cluster on Cloud DNS for GKE, the Autopilot default, sets:

```yaml
gke:
  dns: cloudDns
```

A Standard cluster on kube-dns that runs NodeLocal DNSCache sets `gke.dns: nodeLocalCache` instead. New clusters run NodeLocal DNSCache by default from 1.34.1-gke.3720000.